The child thread limit in a Claude Managed Agents multiagent session (beta) is 25. A thread is the context-isolated event stream in which an agent runs, with its own conversation history. Threads persist so that the coordinator can send a follow-up to a subagent it called earlier, and an idle thread counts toward the 25 just as a busy one does. When a long session needs further threads, the finished ones have to be archived.